# Troubleshooting: a ZDR customer's requests succeed, but their status changed

**Applies to:** platforms on Claude Platform that marked an end customer as eligible and serve them under zero data retention (ZDR) instead of Enterprise Frontier Safeguards (EFS).

**Symptom.** Requests through the workspace for ZDR traffic return no error, yet the customer's status looks wrong.

**Cause.** Anthropic can decline or withdraw ZDR for a customer you marked, and the ZDR workspace might go on serving them without an error. A successful request is therefore not evidence that ZDR still holds.

**Where to look.** Read `programs.efs.status`, which C# and Go name `Programs.Efs.Status`. The field refers to EFS because ZDR and EFS share one eligibility mark, even though ZDR has its own terms and workspace. Check it on a schedule.

**What each result requires.**

- **`rejected`:** Stop ZDR, remove the customer's mark, and serve them as a customer without EFS.
- **`pending`, where the status had previously been `active`:** Stop ZDR.
- **`active`, while the `data_retention_exemption` feature remains `inactive` for more than a few minutes:** Stop ZDR, but leave the mark in place. Taking the mark away would end the customer's EFS approval.

**How to stop ZDR.** Move the customer's requests for models under your ZDR terms to 30-day retention.

**If the status looks normal.** Some refusals never appear in the status. When Anthropic tells you to stop ZDR for a customer, make the same move regardless of what the field reports.